**Q: Our Compliance Access Key can read several claude.ai organizations. Should I loop over them and list cloud sessions one organization at a time?**

A loop isn't needed. `GET /v1/compliance/apps/sessions/remote`, the Compliance API endpoint that lists remote sessions (such as Cowork sessions started on claude.ai web or mobile), is organization-wide by default. When `organization_ids[]` is absent, the results include every claude.ai organization that your key can read. Each returned session carries an `organization_uuid`, so you can tell them apart afterward.

When you want only some of the organizations, add `organization_ids[]` values to narrow the scope. A request accepts up to 500 of them. The endpoint is available only to Claude Enterprise organizations and needs the `read:compliance_user_data` scope.